**Q: I've been avoiding cache diagnostics in C# because we don't ship beta features. Is it still beta?**

No. Version 12.51.0 of the Anthropic C# SDK, released on 2026-09-28, made cache diagnostics generally available (GA). The feature is exposed through `diagnostics`, which that release put on two types: `MessageCreateParams`, the parameters for creating a message, and `Message`, the message object itself.

That means `diagnostics` appears on both sides of a Messages call, on what you send and on what you get back. To use the generally available form, make sure your project references version 12.51.0 or later of the C# SDK. Releases up to 12.50.0 (2026-09-22) came out before cache diagnostics reached general availability in the SDK.